The Canopy build plan, a specification for a JIRA-like app in the archived repository anthropics/riv2025-long-horizon-coding-agent-demo, states that the canonical definitions of its core data entities are the Zod schemas in `shared/src/schemas/`. The field descriptions written in the plan only provide human-readable context. Its instruction to the coding agent reads: "When writing code, ALWAYS import types from @canopy/shared — never redefine them."